A person who asks for a 3D-printed part may want to alter the design afterwards. That stays possible when the design exists as OpenSCAD code and the person receives that code. The Claude marketplace plugin described as working this way is 3D Print Designer: its listing says that Claude writes the OpenSCAD code, checks both a picture and the measurements, and gives the code over for later changes.